A plant-nursery franchise is weighing two clouds for its watering-advice assistant, and the lead developer's comparison sheet has blank cells under "whose schedule?" and "what do we send?"

On Microsoft Foundry, models follow the Claude API lifecycle schedule. Requests send the deployment name, which defaults to the Claude API model ID, or to the alias where one exists. A default deployment of Claude Opus 5.6 is therefore addressed as `claude-opus-5-6`, while a deployment given another name is addressed by that name.

Claude Models on Google Cloud (Google managed) sets its own lifecycle dates, so the Claude API schedule cannot be assumed there. Its ID for Claude Opus 5.6 is also `claude-opus-5-6`, and it offers three kinds of endpoint: global, multi-region and regional.

On the sheet, Foundry shares a calendar row with the Claude API, and the Google managed offering gets a row of its own.